Knowing how much each model costs per month says nothing about which Claude API requests could move to batch processing, so the traffic must be split up before any batch savings are estimated. Three steps do it. The person who owns the application can say which work tolerates delay. Scheduled jobs appear as spikes once the usage report uses narrower time buckets, set with `time_bucket_width`. Traffic that is batched today shows up when the report is grouped by `service_tier`.